A trademark attorney with ten minutes before a client call dreads memos in which every sentence is wrapped in qualifiers. The infringement-triage skill in the ip-legal plugin of Anthropic's claude-for-legal repository prescribes a different tone: "Factor-by-factor, flag-by-flag. No hedging prose."

Hedging is left out because the guardrail at the top of the memo, which says the output is a triage and not a finding of infringement or non-infringement, already does the scope work. The analysis beneath it can then simply analyze, with each factor carrying a flag and a direction of senior, accused or mixed. The skill's stated aim is that a lawyer leaves the output knowing exactly which factors are flagged, which defenses apply, and what they need to do next to either assert or stand down.